**Three organizations, three storage lengths**

Imagine three Claude Enterprise organizations whose users run Claude Code on their own machines. The first has no custom setting, so its captured content is kept 6 years from capture. The second chose a finite 8-year period for all data, and 8 years applies; a 1-year choice, or one set for chats, would apply equally. The third has HIPAA readiness enabled, so the 6-year default is out and content lasts 30 days, less if its custom period is shorter. This per-organization rule is Compliance API local session retention, driven by the custom conversation retention period.